**`disallowed-tools` in skill frontmatter**

`disallowed-tools` is a frontmatter field that skills and slash commands in Claude Code could set starting with version 2.1.152, released May 27, 2026. Frontmatter is the metadata block at the top of the skill or command file. The field removed tools from the model, and the removal applied while the skill was active.